Testing a Claude model at just its lowest and highest effort settings can hide what happens in between: one measured score curve had a knee that such endpoint sampling could not see. Assuming that high always beats medium is also unsafe, because in one measured model family the order was reversed. Both findings describe the effort curve, the relation of score to effort, which is specific to each model family and can be non-monotonic.